Six read-only attributes describe each vault that the Anthropic Terraform provider lists. Three of them record times: `created_at`, `updated_at` and `archived_at`. The other three identify or annotate the vault: `id`, `display_name` and `metadata`. A configuration reaches any of them through an entry of the `items` list on the `anthropic_beta_vaults` data source.

```hcl
data "anthropic_beta_vaults" "all" {}

output "created" {
  value = { for v in data.anthropic_beta_vaults.all.items : v.id => v.created_at }
}
```